**Briefing: measured results from Workato's use of Claude and MCP**

*Subject.* Workato, a software company that connects AI agents to business applications, uses Claude internally and also lets its customers connect Claude to their own systems. The connections are MCP servers, which give Claude access to business data. All figures below are those reported in Anthropic's Workato case study.

*Employee adoption.* Once Claude was connected to Workato's internal business systems through MCP, adoption of Claude among Workato employees rose by more than 700%. The case study's headline states this as a 7x increase. Usage spiked after MCP servers for Gong, Salesforce and internal data systems were activated.

*Sales efficiency.* Workato's own sales team previously needed 3-4 hours to prepare a comprehensive customer synthesis, covering analysis, strategy, dashboards and demo videos. That time fell to 45 minutes, which the case study reports as a 75% reduction. Research that had taken 30 minutes of manual system checks per deal inquiry moved to real time through Claude's access to business systems.

*Customer adoption.* Workato's customers built over 800 custom MCP servers in eight months. Of those, 150+ were created in the final month of that period alone.

*Executive view.* Adam Seligman, Workato's Chief Technology Officer, described the internal effect this way: "Claude Sonnet and Claude Code have really changed the way every employee works, from more seamlessly engaging customers to how we deliver new products."